A shop owner who wants an Instagram story for a sale is the kind of user pictured in one Claude marketplace example of on-brand content. The suggested request is "Make an Instagram story for my boutique sale from the design library." The example belongs to the listing for Adobe for Creativity, the plugin that brings Adobe Creative Cloud tools together.